`/bug` and `/feedback` behave differently in the Claude Code VS Code extension when an organization's policy has turned product feedback off. The commands normally open the problem report, but under that policy they display this notice and the report stays closed:

```
Feedback is turned off by your organization's policy or this environment's settings.
```

The **Report a problem** menu item is also hidden in that case.